**Is there something in the Claude marketplace for finding hotel deals?**

Yes. The Claude marketplace has a listing for Super.com, at claude.com/marketplace/plugins/super-com, which lets people find hotel deals on Super.com from inside Claude. The listing's tagline states its purpose: "Compare hotels and find the lowest rate." The page offers an "Add to Claude" link for bringing the Super.com integration into Claude. Once it is added, the search for deals on Super.com takes place within the conversation with Claude, so a person looking for a room can ask there.